Claude Code handles OAuth2, JWT validation and API key rotation without hardcoded credentials, according to Anthropic's October 27, 2025 article "How to integrate APIs seamlessly." The article adds that Claude Code can suggest implementations using environment variables and integration patterns that match a team's existing secret management approach. Its example prompts include "Build OAuth2 flow for Google Calendar with automatic token refresh" and "Implement JWT validation for microservices."